**Reusing the same agent for later runs**

A developer who plans to run the same workload again on Claude Managed Agents, for example another batch of flagged transactions for a fraud-review agent, can keep the existing agent, because agents carry over from one run to the next. Cleanup at the end of a run can skip the agent entirely. The step to think twice about is agent archiving: nothing requires it, and it cannot be undone.